An older piece of Yusuf's data-pipeline agent trims long results from MCP server tools. He now wants the same trimming for built-in tools, and he notices that the field he has been using is marked as deprecated.

That field is `updatedMCPToolOutput`, from the `PostToolUse` hook's output in the TypeScript Claude Agent SDK. Its replacement is `updatedToolOutput`, which works for all tools and is typed `unknown`. In the example, `trimmed` is the shortened result that Yusuf's own code produces:

```typescript
return {
  hookSpecificOutput: {
    hookEventName: "PostToolUse",
    updatedToolOutput: trimmed,
    additionalContext: "Output was shortened.",
  },
};
```

Switching to the new name gives him a single field for MCP tools and built-in tools alike. A `PostToolUse` output can also set `additionalContext`, shown above, and `classifierContext`, a short note for the auto mode permission classifier that is capped at 2000 characters and must not contain copied untrusted tool output.